**`claude mcp add --web` with an address that has no verified listing**

`claude mcp add --web` tells you to add the connector and then connect it when Claude Code doesn't match the address to a verified listing in the Anthropic Directory. A form opens on claude.ai for this. Review the name and address it shows, and be sure you trust the MCP server before you add it. The form flow is for Pro, Max, and Ultra plans on Claude Code v2.1.330 or later. On Team or Enterprise, the command stops for an address that is neither an organization connector nor a verified listing.